**So my report flags two plugins, one for a `bin/` folder and one for an extra `owners` key in `plugin.json`. Which one is actually failing us?**

The `bin/` folder. A Claude Enterprise Plugins API marketplace validation report splits findings into two lists.

`plugin_errors` holds one `{name, error, error_code}` entry for each plugin that a synchronization would skip, and a single entry makes `valid` false. A top-level `bin/` directory lands here:

```json
{
  "name": "deploy-helper",
  "error": "The plugin has a top-level bin/ directory.",
  "error_code": "marketplace_sync_bin_directory_not_allowed"
}
```

`plugin_warnings` holds findings that leave `valid` alone. The `owners` key appears there with the code `marketplace_sync_plugin_unrecognized_keys`, which marks unrecognized top-level keys in `plugin.json`. Once `plugin_errors` is empty and `marketplace.json` is well-formed, `valid` is `true` even if that warning remains.